**Belvo MCP: a personal finance connector for Claude**

Belvo MCP is a connector listed in the Claude marketplace at claude.com/marketplace/plugins/belvo. A connector, in this setting, is something a person adds to Claude so that Claude can draw on information held elsewhere. The information in Belvo's case is the person's own financial data, which Claude can use when the person asks about their money. The listing carries the tagline "Understand your finances on your own terms" and invites users to "Ask Claude about your own financial life and get answers grounded in your real data."

Belvo's listing names three things that the connector helps with. The first is a clearer picture of where a person stands financially. The second is understanding patterns that the person might not notice on their own. The third is thinking through decisions with answers based on the person's real numbers. These are Belvo's own claims about its product, and all three rest on the same idea: the answers come from the user's actual data.

Availability is stated by country and by kind of data. Two countries are covered, each with two kinds of data. In Brazil, the connector is available for bank accounts and for INSS records. In Mexico, it is available for SAT records and for IMSS records. The pairing matters when reading the listing, because bank accounts are named for Brazil, while the two kinds of data named for Mexico are both record types, SAT and IMSS.